An alert that fires whenever chats were active but no view events arrived can report a loss that never happened. In Anthropic's Compliance API, the absence of view activities during a period with chat messages is not, taken alone, evidence of missing Activity Feed data. The reason is that these records track each app's loading pattern. This applies to the whole `claude_*_viewed` family of activity types, including `claude_chat_viewed`.